The person who signed up through AWS Marketplace may get no email when Claude Platform on AWS requests start failing over spend. That sign-up address is told about tier spend caps and workspace spend limits, but it is left out when an organization spend limit is the cause. That notice reaches only the organization's **Email recipients** list in the Claude Console. The same list also receives tier cap notices, and it receives a workspace limit notice when the workspace has no **Email recipients** of its own.